# Annotated checklist: a tool-using agent loop in the Anthropic Java SDK

An application that runs Claude in a loop with tools touches several features that the Anthropic Java SDK added in autumn 2026. Each item gives the release and any beta condition.

**Compaction**
- [ ] The `compaction` parameter and signed compaction blocks were added in beta in 2.63.0 (2026-09-15). The parameter was modeled as a `CompactionConfig` union.
- [ ] The tool runner gained `compactBeforeNextTurn()` in 2.64.0 (2026-09-18).
- [ ] `thinking_mismatch_allowed` entries in `input_transformations` also date from 2.63.0 and were beta.

**Tool definitions**
- [ ] `BetaRunnableTool` arrived in 2.64.0, which also began rejecting uninstantiable tool and output classes. Confirm that every such class can be instantiated.
- [ ] Version 2.65.0 (2026-09-22) added inline tool definitions and MCP (Model Context Protocol) tool-list pinning (beta), along with support for `claude-opus-5-5`.
- [ ] The web fetch tool gained `url_sources` in 2.63.0. The Managed Agents `web_fetch` tool config received it later, in 2.69.0 (2026-10-07).
- [ ] Typed tool calls for the computer and browser toolsets came in 2.69.0.

**Requests and responses**
- [ ] Cache diagnostics went generally available in 2.66.0 (2026-09-28), exposed as `diagnostics` on both `MessageCreateParams` and `Message`.
- [ ] The `between_tools` thinking type was another 2.66.0 addition.
- [ ] Messages gained the `speed` parameter, and usage gained `usage.speed`, in 2.73.0 (2026-10-15).

A loop that ticks every box needs version 2.73.0 or later. One that uses only the compaction items can run on 2.64.0.